To see which outside apps and services Claude can be linked to, a user of the Claude desktop app selects **Customize** in the sidebar and then **Connectors**, or picks **Plugins** when the sidebar displays that label instead. The same place can be opened at https://claude.ai/customize/connectors. Either route leads to the Connectors directory, where the listed connectors come both from Anthropic and from other providers.